**How to turn browser toolset members on and off with `configs`**

The browser toolset in the Anthropic Python and TypeScript SDKs (beta) is made of members, the individual actions Claude can call, such as `navigate`, `read_console`, and `get_page_text`. Your driver, the class that operates the browser, accepts a `configs` option that holds per-member settings. Use it to enable or disable individual members.

**Step 1: list only what changes.** There is no need to spell out every member. Name the ones whose setting you want to alter and leave the rest out.

**Step 2: pass the option to the constructor.** Suppose `MyBrowser` is your own driver class, it implements `read_console`, and `backend` is the argument its constructor takes. This Python code enables `read_console` and disables `navigate`:

```python
browser = MyBrowser(
    backend, configs={"read_console": {"enabled": True}, "navigate": {"enabled": False}}
)
```

The TypeScript version puts `configs` inside an options object:

```typescript
const browser = new MyBrowser(backend, {
  configs: { read_console: { enabled: true }, navigate: { enabled: false } }
});
```

**Step 3: check that each enabled member exists.** Enabling a member that your class doesn't implement is a configuration error. The example is valid because this `MyBrowser` implements `read_console`. One exception applies: a class that overrides the `execute` method doesn't get that error.

**Step 4: know what happens to disabled members.** With `navigate` off, a `navigate` call from Claude is refused by the SDK before any of your driver code runs. The driver's own `navigate` method therefore needs no extra check for the disabled state.